A tripped circuit breaker in Inference hooks (Claude Enterprise only) has three effects: enforcement stops, Anthropic ceases contacting your AI security server, and every request falls under failure handling, the setting that either blocks it or lets it proceed without inspection. The trip follows sustained webhook failures, such as timeouts or non-200 statuses, that are attributable to the server. Prompt, tool call and file frames all count toward the same breaker, so failed file frames alone can end the checks on prompts and tool calls.